A sourcing engineer knows that the winning casting design depends on a foundry that has not yet been approved for the alloy. The issue would not change which design wins, so he wonders whether it is worth a line in the write-up.

Under the trade-study-report skill in Claude for Manufacturing, it is. The skill tells Claude to name what is still unresolved for the recommended option even when none of it changes the recommendation. Its examples are an untested load case, a supplier not yet qualified for the material, and a tolerance close to demonstrated capability. These go in the Residual risks section of the decision memo, which lists what the recommended option still carries after winning. The foundry belongs there, because a memo with no listed risks reads as though the analysis found none.